A regional bank has no offensive testers on staff and hires a contractor each year to try breaking into its systems. The security manager would like those tests to draw on Claude and considers applying on the contractor's behalf. For Red Team Access, the tier of Anthropic's Cyber Verification Program (CVP) that covers authorized penetration testing, red teaming, and adversary emulation, the application should come from the other side: when an organization relies on outside testers, the testing firm applies. The manager's step is to point the contractor to the program. Red Team Access is for organizations only, on Enterprise or the API. Since the contractor's work is for a customer, it counts as external use, which needs a separate approval after the firm is approved for internal use.